Osman Ramadan, co-founder of Agemo, described how the company designed the infrastructure of its CodeWords automation platform around large language models (LLMs). "We built the environment for LLMs from the beginning, considering them as stakeholders in our infrastructure," he said. According to Ramadan, this lets the team focus on increasing intelligence rather than on model-specific plumbing.